An appended system message, written `{"role": "system", "content": "..."}` and added to the end of `messages[]`, lets an operator change instructions in a Claude API conversation that is already running. Mode switches, refreshed context and dynamically injected state all fit this form. The new entry sits after the conversation history, so the prefix stored by prompt caching stays intact. It needs no beta header, but it works only on supported models and platforms. Claude Opus 5.5 and Claude Haiku 5.5 accept it, for example, while Claude Sonnet 5 does not.

```json
{"role": "system", "content": "..."}
```